An office administrator at a law firm, Gwen, is interested in letting an AI handle routine calls to caterers. Her worry is simple: she doesn't want software dialing a wrong number or asking for something she never intended while she's away from her desk.

PlaceCall's listing in the Claude marketplace addresses exactly this. It states: "No call is placed without you confirming that specific number and brief." The brief is the description of what the call should do. According to the listing, confirmation applies to the particular phone number and the particular brief, so Gwen approves both before the AI caller reaches the caterer. If she wants a second caterer called, or the same one called with a different request, that call also waits for her confirmation.